**Q: To be safe I always set effort to high on Claude. Worst case I pay a bit extra for better quality, right?**

The worst case is paying noticeably more for nothing measurable. Quality is only weakly monotone in effort. In one measured Claude model family, the high notch scored below the low notch on single-run screens. The difference fell inside a measured noise band of about ±6, so it counts as a tie, yet high effort consumed 1.7× the tokens. Cost did rise with effort in every measured row, while quality was less dependable. For this reason the staircase walk, the stepwise search over model tiers and effort levels, never leans on effort improving quality. Measure the notches on your own eval.